Two refusal-related edits come with `/claude-api migrate`, which the `claude-api` Agent Skill uses to bring a codebase to a newer Claude model. The first adds a test for `stop_reason: "refusal"` and places it ahead of the code that reads the response content. The second updates existing fallback code that was written against earlier preview shapes. Together they make up the migration's refusal handling step.